**Approved, and then nothing happens**

An office manager clicks Approve on a supply order that an agent proposed. The developer, Jonas, wrote his client to send the approval and then wait for the agent to request the ordering function a second time. That second request never arrives, and the order is stuck.

Claude Managed Agents (beta) does not repeat the request. An `agent.custom_tool_use` event whose `evaluated_permission` is `ask` holds the call until a `user.tool_confirmation` names the event's id in `tool_use_id`, with `result` set to `allow` or `deny`. If the client allows it, no fresh `agent.custom_tool_use` event follows.

The fix for Jonas is to continue right after allowing: run the ordering tool, then send `user.custom_tool_result` with `custom_tool_use_id` set to that same original id. One id covers the request, the confirmation and the result.